RFC 9728 Protected Resource Metadata discovery is the method that Claude Code's OAuth flow for MCP (Model Context Protocol) servers adopted in version 2.1.85, released on March 26, 2026. From that release onward, Claude Code followed this discovery process for one specific purpose, which was finding the authorization server during MCP OAuth.